A line cropped out of a photographed bill is the usual reason its numbers fail to add up, according to a skill in Anthropic's Small Business plugin, which also says a believable guess does the most harm in that situation. To catch it, Claude sums the lines, tax and freight and compares the result with the printed total. Any gap is stated openly, with the two figures both shown. The ap-processor skill calls this test the footing check.